An escape-room hint service runs an experiment in which some conversations start on Claude Fable 5.1 and finish on Claude Fable 5. The backend faithfully resends every earlier turn, including the thinking blocks that hold the model's reasoning, and the developer assumes that the older model receives them.

It doesn't. As of September 1, 2026, thinking blocks from Claude Fable 5.1 and Claude Mythos 5.1 were preserved across turns only for the model that produced them or a newer one. The Claude API drops a block replayed to an earlier model.

To retain the reasoning, the service should keep a conversation on Claude Fable 5.1 or move it only to a newer model. To see which blocks were dropped, it can send the `thinking-binding-controls-2026-08-01` beta header and read the `input_transformations` response field.